A removal proposal in eval hill-climbing, the loop of changing a Claude-powered app and re-running a fixed eval, should carry two lists: the cases expected to recover once the prompt block is gone, and the cases expected to regress. The second list is needed because transcripts are one-sided evidence. They display what a block causes the model to do. Whatever the block prevents, or enables with no visible action, leaves nothing to read in them.